Moving a Messages API workload from the Claude API to Claude Models on Google Cloud (Anthropic managed) does not take away the ability to ask why a prompt cache missed, and neither does picking a different model, because every model is covered on both platforms. Rebuilding that workload on Managed Agents does take it away. The capability, which compares two consecutive requests and names the first point where they differ, is cache diagnostics.